**Fields a Resumable Messages retry on another model can change**

A Resumable Messages retry on another model resends a refused Claude API request with a resumption token (beta header `resumption-2026-10-08`). Besides `resumption`, it can change the fields that a fallback credit retry can change. Those are the fields that the fallback credit matching rules class as "Can change" or "Can be removed, not added". On a message thread, the retry must send the full conversation, either in a new create request or without `thread`.